`ConsoleSpanExporter` is the OpenTelemetry exporter that prints spans to the console, and it is the basis of a minimal tracing setup for the Anthropic Python SDK. Wrap it in a `SimpleSpanProcessor`, add that processor to a `TracerProvider`, and register the provider. Both `ConsoleSpanExporter` and `SimpleSpanProcessor` come from `opentelemetry.sdk.trace.export`, while `TracerProvider` comes from `opentelemetry.sdk.trace`.

```python
from opentelemetry import trace
from opentelemetry.sdk.trace import TracerProvider
from opentelemetry.sdk.trace.export import ConsoleSpanExporter, SimpleSpanProcessor

provider = TracerProvider()
provider.add_span_processor(SimpleSpanProcessor(ConsoleSpanExporter()))
trace.set_tracer_provider(provider)
```